Version 13.0.0 of the `Anthropic` C# package is the lowest one that satisfies the dependency set on 2026-10-21 for a second package in the same SDK. That second package is Anthropic.Mcp, whose 1.0.0 release introduced the minimum and listed it among its breaking changes. Later versions of `Anthropic` also satisfy the requirement, which was worded as "13.0.0 or later", while earlier ones fall short of what Anthropic.Mcp 1.0.0 needs.